Mode 2 of the gap-surfacer skill, in the regulatory-legal plugin of Anthropic's claude-for-legal repository, is the status report. Its template begins with a "Bottom line" stating how many gaps need action by what date and naming the top 3. Six groups follow: 🔴 Overdue, 🟠 Due in <30 days, 🟡 Open, 👀 Watch items, In progress, and Recently closed, which lists the last 5 with their resolution. Summary lines then give the oldest open gap, a breakdown of gaps by owner, and the number of owner notifications sent.